**What does the auth header look like when self-hosted Claude Managed Agents calls my model gateway? I need `X-Gateway-Auth: Token <credential>`.**

By default the server sends `Authorization: Bearer <credential>`. Two settings, valid with `inference.provider: gateway`, change that. `inference.credentials.send_as.header` names the request header that carries the credential (default `Authorization`), and `inference.credentials.send_as.scheme` is the word placed before the credential (default `Bearer`).

Under any header other than `Authorization`, the default is no scheme, so renaming the header alone sends the credential with nothing in front of it. To get your format, set both:

```yaml
inference:
  credentials:
    send_as:
      header: X-Gateway-Auth
      scheme: Token
```

The environment variables are `CMA_INFERENCE__CREDENTIALS__SEND_AS__HEADER` and `CMA_INFERENCE__CREDENTIALS__SEND_AS__SCHEME`.